A property management app needs Claude to turn unit details into a Word-format welcome packet. The developer assumes that producing real files requires the hosted agent machinery and starts sketching agents, sessions and environments around what is really a single request.

None of that is needed. Agent Skills, which are packaged instructions and files that Claude loads when relevant, work directly on the Messages API. They are enabled with the `container` parameter alongside the code execution tool, through plain `client.messages.create(...)` with no beta header. This is separate from the Managed Agents surface and does not use `client.beta.agents`, `sessions` or `environments`. In Python:

```python
response = client.messages.create(
    model="claude-opus-5-6", max_tokens=16000,
    container={"skills": [{"type": "anthropic", "skill_id": "docx", "version": "latest"}]},
    tools=[{"type": "code_execution_20260521", "name": "code_execution"}],
    messages=[{"role": "user", "content": "Create a welcome packet for unit 4B"}],
)
```